Every few minutes, an e-sports tournament site sends Claude a tiny test message from its Go backend to confirm that the integration still responds. Those checks show up beside the real match-recap requests in the traces, and the developer has been filtering them out by hand.

The Anthropic Go SDK has a client option for this case. Passing `option.WithoutOpenTelemetry()` at construction produces a client that does not use OpenTelemetry:

```go
client := anthropic.NewClient(option.WithTracerProvider(provider))
quietClient := anthropic.NewClient(option.WithoutOpenTelemetry())
```

The option takes no arguments and is given to `anthropic.NewClient` for the client being built. The site keeps `client`, which has a tracer provider (the OpenTelemetry object that creates spans), for writing match recaps. The periodic test message goes through `quietClient` instead, and the manual filter can be deleted.